**The Temporal Plugin for Claude**

The Claude plugin marketplace lists a plugin called Temporal at claude.com/marketplace/plugins/temporal. Its listing describes it as a "comprehensive skill for the entire Temporal lifecycle" and divides that lifecycle into four areas: developing applications, using the Temporal CLI (command-line interface), running and managing Temporal Server, and working with Temporal Cloud.

Four skills come with the plugin. They are named temporal-cloud-setup, temporal-developer, temporal-ops and temporal-serverless. Each has a description that says what it does, and two of them concern getting started and building applications.

The first, temporal-cloud-setup, is for a user who wants to set up Temporal Cloud or get started on it. According to the listing, the skill does the work end to end on the user's behalf: it sets up Temporal Cloud and then runs a sample Workflow there.

Application code falls to temporal-developer. This skill is described as developing, debugging and managing Temporal applications, and it is meant for a user who is building workflows, activities or workers with a Temporal SDK (software development kit). Seven languages and platforms are named for it: Python, TypeScript, Go, Java, .NET, Ruby and Rust.

Set against the lifecycle description, temporal-cloud-setup belongs to the work with Temporal Cloud, while temporal-developer corresponds to developing applications. Someone who is new to Temporal Cloud and also writing a workflow in Go has one need that matches each skill.